**Hook event coverage differs between Python and TypeScript**

Developers who port hook code between the two languages of the Claude Agent SDK should not assume that every event exists on both sides. The Python SDK supports fewer hook events than the TypeScript SDK does. Among the events that TypeScript adds are `TaskCompleted`, `TeammateIdle`, `SessionEnd`, and `SessionStart`, so a hook built around any of them is relying on support in the TypeScript SDK that goes beyond what Python has.